**Q: Is the McGovern Foundation's interest in AI limited to back-office tools like Grant Guardian?**

No. According to Anthropic's case study, the Patrick J. McGovern Foundation (PJMF) envisions AI transforming philanthropy along two dimensions over the next several years. The first is operational: tools like Grant Guardian, its Claude-based tool for reviewing nonprofit finances, will in its view enable greater transparency and strategic consistency in an industry that often lacks standardized processes. The second is helping grantees use AI for their mission-driven work. PJMF trains other funders to evaluate grant proposals that incorporate AI, and its Learning Hub provides workshops and other materials for nonprofits.